Twenty pages is the maximum that the pdf-viewer plugin's text extraction covers, and its stated purpose is narrow: letting Claude read enough to choose what to mark up, never to summarize. That action is `get_text`. Checking annotations after they are placed relies on an image of the page, which `get_screenshot` provides. The view-pdf skill groups both under the extraction actions of its `interact` tool.